The session resource whose `type` is `"github_repository"` brings code hosted on GitHub into Claude Managed Agents (beta). A session resource is something attached to the container in which the agent works. This one is cloned while the session initializes, so the files are on disk before the agent executes anything. In the TypeScript SDK the entry goes in `resources`:

```ts
const session = await client.beta.sessions.create({
  agent: agent.id,
  environment_id: envId,
  resources: [
    {
      type: 'github_repository',
      url: 'https://github.com/owner/repo',
      authorization_token: process.env.GITHUB_TOKEN,
    },
  ],
});
```